**Staying under a firm dollar figure**

If a Claude Managed Agents (beta) session must finish below a firm amount at public list rates, set its cap lower than that amount. Two things can arrive after the cap is crossed. Each thread may complete one more model request's worth of spend, and any tool calls in those responses are still executed, bringing their web searches and running time into the list cost. Leave room for both when picking the `max_list_cost` of the session budget.